The `--print` flag of the Claude Code CLI needs input from one of two places: stdin or a prompt argument. Either of these forms supplies it:

```bash
claude --print "Summarize this repository"
echo "Summarize this repository" | claude --print
```

When neither is present, Claude Code fails with `Input must be provided either through stdin or as a prompt argument when using --print`.